Override is an option that Claude Enterprise admins can turn on for the Claude Code organization default model (v2.1.196 or later). It puts that default ahead of the `model` value in user, project, and local settings. A model saved with `/model` then lasts for the current session only, and when it differs, `/model` shows `Your organization's default (<model>) applies on restart`. In the terminal, `--model`, `ANTHROPIC_MODEL`, managed settings, and `--settings` still decide a new session's model.